The matching-request requirement of fallback credit covers three parts of a retry: the prompt, the tools and the thinking blocks. Each has to repeat the refused request exactly. Fallback credit is the Claude Messages API beta (`fallback-credit-2026-07-01`) in which a refusal returns a token that reduces the cost of retrying on another model. The model itself changes on the retry, for example from `claude-opus-5-5` to `claude-opus-4-8`, while those three parts stay as they were sent the first time.